**Migration guide: adapting a simple Managed Agents loop once dynamic workflows are on (Python SDK, beta)**

Many clients for Claude Managed Agents stop at an idle without asking what else is in progress:

```python
case "session.status_idle":
    if event.stop_reason.type == "end_turn":
        break
```

Once the agent can start workflow runs (jobs for work with many pieces, such as hundreds of documents), make these changes.

**1. Gate the exit on open runs.** A paused run, such as one your interrupt paused, remains open but lets the session leave `running`, so the old check can fire with work outstanding. Keep a set named `open_runs`, filled at `workflow_run.created` and cleared per run at `workflow_run.status_ended`:

```python
case "session.status_idle":
    if not open_runs and event.stop_reason.type == "end_turn":
        break
case "session.status_terminated":
    break
```

These two branches are the loop's only exits. The first is trustworthy because no `end_turn` idle is emitted before the agent has read the ending notice that the server sends it after a run ends. If your client also sends interrupts, add logic to ignore the idles that your own requests cause.

**2. Check the order of calls.** `client.beta.sessions.events.stream(session.id)` comes first, and the `user.message` carrying the task is sent afterwards.

**3. Route tool calls by `evaluated_permission`.** Answer an `agent.custom_tool_use` marked `allow` as soon as it arrives. Wrap the send in a handler for `anthropic.BadRequestError`, since the server can refuse an answer with a 400 after it has archived the call's thread; log the refusal and continue. An `agent.tool_use`, `agent.mcp_tool_use` or `agent.custom_tool_use` marked `ask` waits indefinitely for your answer, so give it a branch. Deny when nobody is attending, and never allow everything, which would turn `always_ask` into always allow.